An awareness campaign and a traffic campaign on X Ads (Twitter Ads) call for different measures. Traffic is judged by link clicks and downstream sessions, while awareness is judged by CPM, or cost per thousand impressions, together with reach/frequency where those are available. This mapping from business outcome to measurable result is what the `x-ads-campaign-plan` skill has Claude do, as part of the marketplace plugin X Ads - Automations.app.